# Dynamic context injection in Claude Code skills

A Claude Code skill is a set of instructions stored in `.claude/skills/<name>/SKILL.md`. Some tasks depend on live data, such as the current branch or the diff under review. Dynamic context injection supplies that data before the skill runs. The syntax is an exclamation mark followed by a shell command in backticks, as the skills reference in the claude-code-setup plugin (anthropics/claude-plugins-official) shows:

```yaml
## Current State
- Branch: !`git branch --show-current`
- Status: !`git status --short`
```

The first line brings in the current branch, and the second brings in the working-tree status. Each command's output replaces its placeholder before Claude sees the skill content. What Claude reads is therefore the result, such as a branch name, and not the command.

Two sample skills in the same reference rely on this mechanism. The `pr-check` skill reviews a pull request against a project-specific `checklist.md` stored beside its `SKILL.md`, and it pulls in the pull request's diff and description:

```yaml
## PR Context
- Diff: !`gh pr diff`
- Description: !`gh pr view`
```

Its instructions tell Claude to mark each checklist item ✅ or ❌ with an explanation. The frontmatter sets `context: fork`, which runs the skill in an isolated subagent.

The `release-notes` skill generates release notes from the commits made since the last git tag. It injects both the commits and the tag:

```yaml
## Recent Changes
- Commits since last tag: !`git log $(git describe --tags --abbrev=0)..HEAD --oneline`
- Last tag: !`git describe --tags --abbrev=0`
```

Both skills set `disable-model-invocation: true`, so the user can invoke them and Claude cannot.